A morning brief, a Tasks tab and one continuous message thread are the three things Anthropic names when it sketches a day spent with its proactive agent app for busy professionals. In that app Claude comes to the user first, and Anthropic says it keeps work moving without constant prompting. The product's name is Claude Duet.